**Built-in connectors in Claude Desktop on 3P**

Built-in connectors are copies of MCP (Model Context Protocol) servers that ship inside Claude Desktop on third-party (3P) deployments. The server code is already part of the app, so an administrator has nothing to install and nothing to host. Turning one on takes an entry in the `managedMcpServers` managed configuration setting. That entry activates the bundled server, and Claude Desktop runs it.